**Following a weather question from search to call**

A user asks about San Francisco's weather, and the weather tool is deferred, meaning it loads only on discovery. Claude 4.5 or a later model searches, receives a match, and calls `get_weather`, all within one Claude API response that stops with `stop_reason: "tool_use"`. The search appears as a `server_tool_use` block with a name such as `tool_search_tool_regex` and an ID starting with `srvtoolu_`. The results follow in a `tool_search_tool_result` block, and the call to `get_weather` is a `tool_use` block. This sequence is the response format of the tool search tool.